The `handler` function in the listener-creator skill's template, from Anthropic's Email Agent Demo, is an exported async function. It receives an `email` of type `Email` and a `context` of type `ListenerContext`, and returns `Promise<void>`. Both types, along with `ListenerConfig`, are imported from `"../types"`.

```typescript
import type { ListenerConfig, Email, ListenerContext } from "../types";

export async function handler(email: Email, context: ListenerContext): Promise<void> {
  if (!email.from.includes("example@email.com")) return;
}
```